**Q: Content redaction read one way on Monday and another way today in the Compliance API's effective settings. How do I find out who's responsible?**

The effective organization settings endpoint can't tell you. It shows the resolved state at the moment you read it and takes no snapshots, so it holds no record of Monday's value or of who made a change.

Turn to the Activity Feed for who changed what, and when. Changes to most of these settings surface there as events. Note the word "most": an event is not promised for every setting. A third tool answers a different question. For the current results of Anthropic's recommended security controls, use Security posture in the Compliance API.